**Design note: guidance versus enforcement for Claude Tag on GitHub**

Teams that let Claude Tag change GitHub repositories from Slack have two kinds of tool for shaping its work. Written guidance tells Claude what the team wants. Repository settings determine what is actually possible. A requirement that must hold belongs in the second group.

*Merging.* Writing "I do the approving and merging" into a task is recommended, since it states who is meant to merge. The sentence controls nothing, however, and Claude can lose track of it. Branch protection rules that restrict who can merge apply to Claude as well, so a team that doesn't want Claude merging turns them on and lets them do the enforcing.

*Approval.* Claude can't approve a pull request that it opened. The person who asked for that pull request can approve it. Where that isn't enough, a second approval on Claude's pull requests can be required as a separate step.

*Conventions.* A `CLAUDE.md` file at the repository root is the place for conventions Claude should follow, such as file layout, pull request labels, and dependencies to install. It guides and does not gate. When a pull request must carry a label or must pass a check, that requirement should be a repository rule.

*Reach and authorship.* The instruction files are `CLAUDE.md`, `.claude/CLAUDE.md`, the `.claude/rules/*.md` files, and the skills in `.claude/skills/`. Anyone with write access to the repository can edit them. An edit isn't limited to one Slack channel, because these files reach every Claude Tag session that works in that repository, whichever channel the session started in.